**Where do I edit Claude Code's org-wide settings? I opened the admin page and it says I don't have access.**

The page you want is in the claude.ai console under **Organization settings > Claude Code > Managed settings**, at https://claude.ai/admin-settings/claude-code. That is where server-managed settings, the Claude Code configuration that Anthropic's servers deliver to your users, are defined.

The access message is about your role. Viewing and editing this configuration takes the Owner or Primary Owner role in your Claude organization. In a Team or Enterprise organization, if the page tells you that you don't have access, ask an Owner or Primary Owner to make the change for you.